A technical writer asks Claude Code for an explainer page about her company's checkout flow. In her earlier hand-made pages, the drawings looked fine on a white background but became hard to read for colleagues using a dark theme, and some drawings added nothing to the text.

For pages published as artifacts, Claude Code ships a bundled skill, meaning a prompt handed to Claude, that addresses both problems:

```
/artifact-diagramming
```

It loads diagramming guidance for Claude to follow in artifacts. The guidance covers when a diagram helps, what to draw, and how to write inline SVG that stays legible in light and dark themes. She runs it and then asks for the checkout explainer.

The skill requires Claude Code v2.1.221 or later. Even on a recent version, `/artifact-diagramming` is offered only in some sessions that have artifacts, so it may be absent from her `/` menu.